What to do next on a deal matters more than any other field, according to the crm-autopilot skill in Anthropic's Small Business plugin, which singles out Next step as the most important column. Beside it sit Next step date and an automatically updated Last activity. The remaining columns are Deal (a short name the owner will recognize), Company, Contact, Value, Stage, Source (how they found the business) and Notes. All ten belong to the Deals tab of the skill's lightweight CRM, built for owners who lack a CRM.